For a retrospective on last year's product launch, a hardware startup's developer wants a timeline of when the team shared design files with Claude. Most of those files have since been deleted, and he assumes that the history went with them.

The history is still available. In the Claude Compliance API, a deleted file's content is gone and requests for it return a 404 `not_found_error`, but its activity records stay in the Activity Feed for the 6-year retention window. He can build the timeline by calling `GET /v1/compliance/activities` with `claude_file_uploaded` and `claude_file_deleted` in the `activity_types[]` filter.

Two limits apply. The records do not restore the file, so the timeline cannot offer downloads. Files deleted along with a chat have no `claude_file_deleted` activity, so he should also request `claude_chat_deleted`, which is itself not recorded when the retention policy removes a chat.